A small museum is generating captions for its digitized photo archive. A volunteer developer submits a large background job to Claude, and the curator says she will look at the captions "sometime next quarter." The developer assumes the output can simply wait on the server until then.

It can't wait that long. Results from Claude's Message Batches API, the asynchronous way to run many Messages API requests, are available for 29 days after the batch is created. The clock starts at creation, so time spent processing counts toward those 29 days.

The fix is to copy the results into the museum's own database soon after the batch ends. In the TypeScript SDK:

```typescript
for await (const result of await client.messages.batches.results(
  messageBatch.id,
)) {
  // store result under result.custom_id
}
```

The curator then reviews the stored copy whenever she has time.